The Clinical Trial Forecast style guide, in Anthropic's anthropics/life-sciences repository, says that the report's own sequencing or timing must never read as if it were standard practice. The guide does not fix a single way to flag this and calls the choice a judgement call. The options it gives are writing "we propose", writing "we estimate", or framing a passage as a plan.